Three states describe where a geometry estimate stands in review in the claude-for-manufacturing plugin (anthropics/claude-plugins-official on GitHub): draft, confirmed or declined. The estimate is the plant's internal description of how it would make a part, covering stock, datums, features, setups and operations. Anthropic's geometry estimate contract stores the review state in a field that cannot be omitted, an enum named `approval.status`, whose allowed values are written `draft`, `confirmed` and `declined`.